# Legacy systems and modern systems compared

Anthropic's Code Modernization Playbook contrasts legacy systems with their modernized replacements when it sets out the return on investment of code modernization. Four points of comparison follow, each of them the playbook's own claim.

**Feature delivery.** Legacy systems impose technical barriers that require specialized knowledge and careful orchestration. Once those barriers are eliminated, the playbook says, development teams deliver features dramatically faster, and projects that ran for multiple months compress to weeks.

**Handling load.** Applications built with modern programming languages, frameworks and architectures handle increased workloads more efficiently than their legacy counterparts. The playbook adds that they often do so with fewer resources and at lower operational cost.

**Security.** A modern system incorporates current security practices, and it gets regular updates from active vendor and open source communities. According to the playbook, the latest practices and technologies give sensitive data and customer information better protection against increasingly sophisticated cyber threats.

**Failure behavior.** Single points of failure plague legacy systems, in the playbook's account. In such a system, the failure of one component could bring down entire business operations for hours or days. High-availability architectures eliminate these single points of failure.

The playbook groups the first two comparisons under the heading "Speed and scale" and the last two under "Risk reduction."